`--json output path must end in .json` is an error from `claude plugin eval`, the Claude Code shell command that runs a plugin against test cases and scores the results. It appears when the target was written after `--json`, so the command read the target as the output path. One fix is to put the target first:

```bash
claude plugin eval . --json
```

The other fix is to give `--json` an explicit path that ends in `.json`.